**Sandbox keys locked with `false` in Claude Code managed settings**

`filesystem.disabled`, `enableWeakerNestedSandbox`, `enableWeakerNetworkIsolation`, `allowAppleEvents`, `allowNestedUserNamespaces`, `allowNewRepositories`, `network.allowAllUnixSockets` and `network.allowLocalBinding` are Claude Code settings that loosen Bash sandboxing, each named by its path in the `sandbox` object. Setting each one to `false` in managed settings locks it against developer changes.

```json
{
  "sandbox": {
    "enableWeakerNestedSandbox": false,
    "enableWeakerNetworkIsolation": false,
    "allowAppleEvents": false,
    "allowNestedUserNamespaces": false,
    "allowNewRepositories": false,
    "filesystem": { "disabled": false },
    "network": {
      "allowAllUnixSockets": false,
      "allowLocalBinding": false
    }
  }
}
```